**Slightly nervous about tool search on the Claude API. If most tools are hidden until searched for, does accuracy suffer?**

It didn't in Anthropic's test. On an earlier Claude model, an issue-triage agent ran with its own two tools plus real definitions from public MCP servers, up to 502 tools in total. Accuracy stayed in the same range whether all definitions were loaded or the extras were marked `defer_loading` behind tool search, and the model never called a wrong tool. The finding works in both directions: deferring didn't hurt results, and loading everything didn't either. At that scale, unused definitions cost money rather than correctness. The measurement covers that earlier model and catalogs up to 502 tools.